**I saw the rulebook took 9 of 14 in the run1-toml difference report. Does that mean nine specific written rules each proved correct?**

No. The report, kept in Anthropic's code-migration-kit-with-claude-code repository, compared a rulebook-driven and a scratch TypeScript port of toml 0.10.2's encoder. It judged the rulebook's wins real and called rows 5, 7 and 10 of its difference table decisive and evidence-backed. It also noted that four of the nine wins rested on the posture set in rulebook section S0, "translating, not improving", rather than on a specific written rule. The losses showed a pattern too: both rows where the scratch baseline was right ("native right") and the one row where both ports were wrong landed on questions that the rulebook never answered.